**Checking requests with and without reqwest in Anthropic's Rust SDK**

Some tests of Anthropic's Rust client have to run even when reqwest is absent. For those, `MockHttpClient` supplies the answers and `InstantSleep` handles the waits, both from `transport::mock`. To verify what is actually sent on the wire, a test launches a scripted server out of `tests/support` and makes assertions about the received request. Coverage of generated code belongs in the generator, leaving hand-written tests to hand-written code. This is the testing guidance in the CLAUDE.md of anthropic-sdk-rust.